A customer of a bike-shop chat assistant found it had forgotten everything mid-conversation. The logs show a successful HTTP status on the call that condenses the history, after which the code overwrote the history with nothing.

On-demand compaction on the Claude API (beta header `compact-2026-09-04`) yields a summary block only if the summarization call finishes normally, with text and without a tool call. Any other ending still returns 200, but `content` is empty and `stop_reason` is whatever the call ended with. The check therefore comes first. In Python, where `summary` is the compaction response:

```python
if summary.stop_reason == "compaction":
    history = [{"role": "assistant", "content": summary.content}]
```

When the test fails, the assistant keeps its history, carries on, and compacts later, which is possible in every case. The unsuccessful call is still billed and appears in `usage.iterations`, with zero usage when no call could be made.